The CLAUDE.md file in the GitHub repository anthropics/claude-agent-sdk-typescript is guidance for Claude Code and other coding agents working in that repository. Its content sits under one heading, "Security hardening for GitHub Actions". It describes three protections for workflow jobs that call Claude, a check that fails when some of them are broken, and the way to record an exemption. It closes with rules about minimal workflow permissions and keeping tokens and environment variables out of logs.